A program manager was asked to put dates on a plan that would grow from one small trial into replacing old software across the company. Anthropic's Code Modernization Playbook says this path from initial pilot to enterprise-wide transformation typically follows a predictable pattern that organizations can plan around, and that moving in phases lets teams build confidence and expertise while minimizing risk. Its example timeline has four phases. In weeks 1-2, the team picks a low-risk, high-visibility legacy system and studies it. Weeks 3-4 deploy Claude Code to analyze the code and build a proof of concept. Weeks 5-8 complete the first full migration from on-premise servers to cloud. From month 3 onward, the work expands to increasingly complex systems. The playbook offers these dates as an example.